Skimming a few pull requests and declaring the output better is how a meal-kit company has judged each edit to its review prompt. The lead developer has a collection of past changes with known bugs and wonders what to measure as she revises the prompt for Claude Sonnet 5.

The gains to validate are recall and F1 score. Recall is the share of known bugs that get reported, and F1 combines recall with precision. The method is to iterate on the prompt against a subset of the team's evals or test cases, rescoring after each revision. Precision alone could mislead here: when a prompt for Claude Sonnet 5 contains conservative wording such as "don't nitpick," precision typically rises while measured recall can fall. Her known-bug collection supplies the subset.